**Blocked from the company's own GitHub**

Gareth administers developer tools at an insurance firm that runs GitHub on its own servers. A ticket arrives from an engineer who tried to add the team's plugin catalog from that server's URL and was stopped by a policy error.

The server is GitHub Enterprise Server (GHES), and the catalog is a Claude Code plugin marketplace, which Claude Code installs plugins from. A policy error when adding a marketplace from a GHES URL means the organization has restricted marketplace sources. Resolving it falls to an admin, so Gareth needs to add a `hostPattern` for the GHES host.

He checks the ticket's wording first, since another GHES failure has a different cause. A GitHub access error seen when adding the marketplace from claude.ai means the person's own GitHub Enterprise account isn't connected yet.